**Claude skills directory**

The Claude skills directory is a collection of partner-built skills located at claude.com/connectors. Anthropic announced it on December 18, 2025 and described it as growing. Partners named in the announcement include Notion, Canva, Figma and Atlassian, along with others. Each entry is a skill, Anthropic's term for a repeatable workflow that Claude has been taught.